A new hire was added to a group and signed in twice, yet neither event appears in the history view that a developer built for a shipyard group's maintenance-manual assistant. Other events from the team show up normally.

The team's Claude Console organization is linked to a Claude Enterprise parent and has Enterprise Frontier Safeguards, so the Compliance API records its activity. Sign-ins and group changes are different: they belong to the parent organization, which centralizes identity for the organizations beneath it. While the parent's Compliance API is off, these activities aren't recorded, even for the linked organization's own members, so no Activity Feed query returns them.

The change has to come from the parent. When it turns on the Compliance API, activity recording starts for every linked organization. Activity that wasn't captured while the API was off can't be recovered later.